A pair-writing tool for grant proposals resends the whole conversation with each revision, so applicants on their twentieth edit cost far more than those on their first. Part of that history is Claude's earlier reasoning: thinking blocks that stay in the context are billed again as input tokens.

Prompt caching on the Claude API fits this pattern. With it, earlier turns, thinking included, are billed at the cache read rate. That rate differs by model, so savings should be estimated from the price of the model in use.

One habit of this tool would undo the benefit. It changed its thinking settings between light copy edits and full rewrites within a session. The thinking settings must stay the same for the cache to keep matching, so the developer should choose them once when a session starts and hold them for every turn.